**Choosing between the two AWS options**

A requirement that AWS alone process conversation data rules out Claude Platform on AWS, where conversations go to Anthropic regardless of the workspace's AWS region. An organization with that requirement, deploying Claude Desktop on third-party (3P) so that the app sends inference to a provider of its choosing, should configure Amazon Bedrock instead. There, data handling is governed by Amazon Bedrock.